**I'm new to plugins, so forgive the basic question. Why would I want CLAUDE.md Management at all? What problem is it supposed to solve?**

According to its Claude marketplace listing, the CLAUDE.md Management plugin exists to keep project memory "fresh and effective." Project memory here means the CLAUDE.md files in a repository. The listing gives the goal as ensuring that Claude always has the context it needs to work efficiently in your codebase. The plugin pursues that goal in two ways: it audits the quality of the CLAUDE.md files you already have, and it captures learnings from working sessions so they can be added to those files.